**Getting a Grid workspace's Claude data deleted, or keeping it**

Order matters for an admin who wants a Slack Enterprise Grid workspace's Claude Tag data deleted and whose workspace is covered twice, once by its own app installation and once at the Grid level. First, a Slack Org Owner or Org Admin takes the workspace out of the org-wide installation. Only then does the admin uninstall the app from the workspace. Skipping the first step on a Grid connected to Claude means the deletion might not happen. An admin who wants the data preserved shouldn't uninstall the workspace's own installation at all.